**Q: How does srt cope on Linux when a sandbox config has so many mounts that the command gets huge?**

Anthropic Sandbox Runtime (srt) runs the wrapped string as one argument of `sh -c`, which Linux caps at 32 pages (128 KiB with 4 KiB pages). If the profile would not fit with 4 KiB to spare for a caller's own prefix, srt writes its mounts to an unnamed `O_TMPFILE` file that the wrapping process holds open. The string then reads:

```
/bin/sh -c '…' srt-args /proc/<wrapping pid>/fd/<n> bwrap … --args 9 …
```

This opens the profile on fd 9 and runs bubblewrap, which reads it through `--args`. The file holds mount paths only; the environment and the command stay on the command line.